**What comes back when a heartbeat is recorded for a self-hosted environment work item? I want to know the shape before I parse it.**

The Claude API's beta Record Heartbeat endpoint (`POST /v1/environments/{environment_id}/work/{work_id}/heartbeat`) returns a `BetaSelfHostedWorkHeartbeatResponse` object with five fields. `type` is `"work_heartbeat"`. `last_heartbeat` is a string holding the latest heartbeat's timestamp, `lease_extended` is a boolean, `state` is the work item's current state, and `ttl_seconds` is a number giving the lease's effective TTL. A 200 response with placeholder values looks like this:

```json
{
  "last_heartbeat": "last_heartbeat",
  "lease_extended": true,
  "state": "queued",
  "ttl_seconds": 0,
  "type": "work_heartbeat"
}
```